A developer of a tax-form explainer wrote `effort="xhigh"` in a notebook as a reminder and now needs the real syntax for telling Claude how many tokens to spend. In the Anthropic Python SDK, the effort level is a string stored under the key `effort` inside the `output_config` argument of `client.messages.create`:

```python
import anthropic

client = anthropic.Anthropic()
response = client.messages.create(
    model="claude-opus-5-6",
    max_tokens=16000,
    output_config={"effort": "xhigh"},
    messages=[{"role": "user", "content": "Explain what a tax deduction is."}],
)
```

Anthropic's example for comparing levels uses five values: `"low"`, `"medium"`, `"high"`, `"xhigh"` and `"max"`. Levels differ by model, so the developer should confirm that the chosen model has a level before sending it, and remove any missing value from a list that the app loops over. The Effort page of the Claude Platform documentation lists the models that support `max` and `xhigh`.